**Explaining why each step of a command is there**

The reason behind a step in a Claude Code slash command can be recorded in an HTML comment right beside that step. A sample deployment command does so for its pre-flight checks: ``!`git branch --show-current` `` carries a comment that it prevents deploying from the wrong branch, and ``!`npm test` `` carries one about not deploying broken code. When the target is production and the branch is not main, the command shows a warning and says "This is unusual. Confirm this is intentional." The plugin-dev command-development skill names this technique "inline explanations".